An engineer responsible for a build pipeline notices that an agent-driven test behaves one way on his laptop and another way on the build server. He suspects that configuration files on each machine are leaking into the run, and he wants to state exactly which ones count.

The `setting_sources` option of the Claude Agent SDK for Python does this. Added in version 0.1.0, it specifies which filesystem settings locations to load, chosen from `["user", "project", "local"]`, and it improved isolation for CI/CD, testing and production deployments. To load only the project location, he writes:

```python
from claude_agent_sdk import ClaudeAgentOptions

options = ClaudeAgentOptions(setting_sources=["project"])
```

Being explicit matters because the default shifted: 0.1.0 loaded no filesystem settings automatically, while from 0.1.53 they loaded unless the developer opted out. On 0.1.60 or later, `setting_sources=[]` opts out.